Nadia set up a connection so that her coding assistant could reach the company's Slack, but when she starts a session the expected tools are missing. She needs to know where such connections are configured and how to see what failed.

Claude Code functions as an MCP (Model Context Protocol) client, meaning it connects to MCP servers that extend its capabilities. Anthropic's November 2025 guide to CLAUDE.md files lists three ways to configure those servers: project settings, global configuration, or checked-in `.mcp.json` files. Nadia can look at whichever of these holds her Slack server's setup.

For her exact symptom, the guide points to the `--mcp-debug` flag, which helps troubleshoot connection issues when tools don't appear as expected. Once the server connects, the guide suggests describing how Claude should use it in CLAUDE.md, the project context file that Claude Code loads into every conversation.